**How to check a corporate launcher when Code sessions don't start**

These steps are for administrators of Claude Desktop on 3P who set `claudeCodeProcessWrapperEnabled` to `true` so that Code sessions start through a corporate launcher, the organization's own program for starting Claude Code. A launcher that Claude Desktop can't use stops the session from starting at all. Work on the machine where the session runs: the macOS or Linux device, or the macOS or Linux SSH host.

1. **Confirm that the file exists and can be executed.** A missing launcher file blocks the session, and so does a file that isn't executable. With an example path, a shell test covers both:

   ```sh
   test -x /usr/local/bin/corp-launcher && echo "found and executable"
   ```

2. **Review the value that names the launcher.** Look in Claude Code's managed settings for `processWrapper`, or for `CLAUDE_CODE_PROCESS_WRAPPER` in the `env` block. Even with a working file, the session fails to start when this value doesn't follow Claude Code's launcher value format.

3. **Compare Claude Code versions.** If the user sees the card `Your organization's launcher started a different Claude Code version`, read its details, which list the version or versions that Claude Desktop accepts. The launcher should run the engine at the path that Claude Desktop passes.

4. **For SSH sessions, go through the checks on the host**, including the version check.

The steps cover the three kinds of cause to check: the launcher file or value, the Claude Code version that the launcher runs, and the checks on an SSH host. That list isn't exhaustive, so a session can still fail to start for another reason after all four steps pass.